**PHP shop here. Are the agent helpers Python and TypeScript only?**

*I assumed the automatic tool loop and MCP support in the Claude SDKs skipped PHP. We also have one Rust service.*

PHP is covered. The tool runner, a beta helper that runs the tool-calling loop for you, ships in seven Claude SDKs: PHP, Ruby, C#, Go, Java, TypeScript, and Python. Each of those seven can also turn the tools of an MCP server into runner tools, so don't write that bridge yourself.

Your Rust service is the different case. A tool-using agent in Rust uses the manual agentic loop, in which your code calls the API, executes the tools Claude requests, returns the results, and repeats.